`anthropic.AuthenticationError` and `anthropic.PermissionDeniedError` are the two credential exceptions in the Anthropic Python SDK. The first is raised when the API key sent to the Claude API is invalid. The second is raised when the key lacks permissions that the request requires. Each gets its own `except` clause, so the program can report the right cause.

```python
import anthropic

client = anthropic.Anthropic()

try:
    response = client.messages.create(
        model="claude-opus-5-6",
        max_tokens=1024,
        messages=[{"role": "user", "content": "Hello"}],
    )
except anthropic.AuthenticationError:
    print("Invalid API key")
except anthropic.PermissionDeniedError:
    print("API key lacks required permissions")
```